**Q: TypeScript, Claude Files API: how do I upload a PDF that expires after a day, and how do I see when that will be?**

Pass `expires_in_seconds` next to `file` in the upload call. One day is 86,400 seconds, which sits inside the allowed range of 3,600 to 7,776,000. The returned object reports the expiry time in `expires_at`.

```typescript
import Anthropic, { toFile } from "@anthropic-ai/sdk";
import fs from "fs";

const client = new Anthropic();

const temporary = await client.files.upload({
  file: await toFile(fs.createReadStream("report.pdf"), undefined, {
    type: "application/pdf",
  }),
  expires_in_seconds: 86400,
});
console.log(`Expires at: ${temporary.expires_at}`);
```

Run this with `@anthropic-ai/sdk` 0.119.0 or later and no beta header. The day is counted from the upload, and the expiry is fixed once set.